# Before and after: tightening a weather-service credential

An agent on Claude Managed Agents (beta, header `managed-agents-2026-04-01`) calls `api.weather.example.com` with a key stored in a vault as an environment variable credential. This credential type is not available with self-hosted sandboxes. Sandbox code sees a placeholder, and Managed Agents substitutes the real key in outgoing HTTPS requests to hosts the credential allows.

**Before.** The create request left out `injection_location`, which enables both header and body injection. The credential's `networking` was `unrestricted`, so the key was substituted for any host the environment let the sandbox reach.

**After.** The team confirmed that the service reads its key from a header. That check comes first, because a service expecting the key in the body would receive the placeholder and reject the request. The team then set `injection_location` (`injectionLocation` in Java and PHP, `InjectionLocation` in C# and Go) to:

```json
{"header": true, "body": false}
```

Both fields are named, since an update changes only the fields it sends. Sending `header` alone would have left body injection on.

The credential's `networking` became `limited`, with the one exact host. That entry does not open the host, so the environment lists it too (Python SDK):

```python
environment = client.beta.environments.create(
    name="weather-agent",
    config={
        "type": "cloud",
        "networking": {
            "type": "limited",
            "allowed_hosts": ["api.weather.example.com"],
        },
    },
)
```

**What improved.** Request bodies are often built from content the agent reads, so a key in a body is more exposed.

**What remains.** Code can still use the key on every host the credential allows. Responses arrive in the sandbox unredacted, so a host that echoes request headers would hand the key back within the model's reach. For that reason the team keeps such hosts, wildcards and shared-hosting domains off the credential's list.